# The boundaries of a fallback credit token

A fallback credit token arrives in the `stop_details` of some refusals on the Claude Messages API, under the `fallback-credit-2026-07-01` beta. Sent with a retry on another model, it lowers the cost of caching the conversation there. A second field, `fallback_has_prefill_claim`, tells you whether the fallback model can continue the partial answer. Several features limit how these fields behave.

Server tools narrow the kind of retry that qualifies. Consider a request in which such tools have already executed and the refusal reports `fallback_has_prefill_claim` as `true`. The token then works for one shape of retry only: one that continues the response, by adding the refused content as a final assistant message. A continuation doesn't repeat the tools that already ran. A retry that begins the answer afresh can run them again, and those runs can be billed again.

Resumable Messages use a different mechanism. When a request enables `resumption`, the parameter `fallback_credit_token` is not allowed on it. Refusals of such a request return `null` for the token and `null` for `fallback_has_prefill_claim`, so retry code finds no credit token to forward. The resumption token supplies the same credit for those requests.

Batch processing sits outside the feature in both directions. A refusal inside a batch comes back without a credit token, and a token obtained elsewhere can't be redeemed by a batch request.

Some refusals carry no token at all. Retrying after one of them is subject to the same server tool cost, since the tools can execute and be charged once more.